**Decision guide: which refusal fallback fits your C# application?**

When a Claude model declines a request, a fallback hands it to another model. The Anthropic C# SDK offers three ways to set this up, and the platform is the first thing to check.

**Where does the code run?** The two server-side forms, `"default"` and array, are documented only for the Claude API and Claude Models on Google Cloud (Anthropic managed). On any other platform, put a `BetaRefusalFallbackHandler` in the `Handlers` property of that platform's client. One restriction applies there: a `claude-sonnet-5-5` request that sends `between_tools` can't use the handler.

**On a supported platform, who picks the fallback model?**

| You want | Set on the `client.Beta.Messages` request |
|---|---|
| The recommended model for the decline's category | `Fallbacks = new Default()` |
| Models you name yourself | `Fallbacks = new([new("claude-opus-4-8")])` |

Both rows are beta and need `Betas = ["server-side-fallback-2026-07-01"]`. With `new Default()`, only declines in a category that has a recommended fallback get re-served, and this happens inside the same call. Declines in the remaining categories stay refused. For the array form, keep the outer `new(...)`: assigning a bare `[...]` on the request fails to compile.

**Is the request for a Sonnet model?** The array is constrained for two of them. A `claude-sonnet-5-5` request can list `claude-sonnet-5` and nothing else. A `claude-sonnet-5-6` request can list only `claude-sonnet-5-5` and `claude-sonnet-5`.